`IZoomVideoSDKChatHelper` is the chat singleton of the Windows Zoom Video SDK, returned by `sdk->getChatHelper()`. The Zoom plugin's video-sdk skill, in Anthropic's knowledge-work-plugins repository, shows two sending methods on it. `sendChatToAll` messages everyone, and `sendChatToUser` takes a user as its first argument and sends that person a private message. Chat events reach the app through `onChatNewMessageNotify`, a callback in its `IZoomVideoSDKDelegate` implementation.

```cpp
IZoomVideoSDKChatHelper* chatHelper = sdk->getChatHelper();

chatHelper->sendChatToAll(L"Hello everyone!");
chatHelper->sendChatToUser(user, L"Private message");

// Events arrive in delegate
void onChatNewMessageNotify(...) override { }
```